**Is the original data at risk when moving Claude Desktop to Claude Enterprise?**

An administrator may wonder whether users' existing chats and sessions get altered or removed when Claude Desktop leaves a cloud provider, or whether the transfer could begin by itself. Neither happens. The data belonging to the app on the cloud provider, called Claude (third-party), is neither modified nor deleted at any point. No content moves until the administrator has switched the migration on. Both guarantees are part of how the Claude Desktop migration to Claude Enterprise works.